A founder building a note-taking service needs to pull audio and video out of Zoom calls while they are still happening, and he is also considering an automated participant for those calls. The `choose-zoom-approach` skill in the partner-built Zoom plugin for Claude, in Anthropic's knowledge-work-plugins repository, lists this problem type as "Real-time media extraction or meeting bots."

Its recommendation is the Zoom surface called RTMS (`rtms`), plus the Meeting SDK (`meeting-sdk`) when needed. A surface is one of Zoom's integration products. The pairing is conditional: RTMS comes first, and the Meeting SDK joins it only if the design calls for it. This fits the skill's general instruction to pick the smallest correct surface and add only the supporting pieces actually required. The founder would therefore start from RTMS and then check whether his bot requires the Meeting SDK too.